The working folder gives Claude Cowork its context for triaging non-disclosure agreements (NDAs). To set it, put your standard mutual NDA template and your NDA playbook in one folder on your machine, then click **+ Add folder** in the Claude desktop app and select that folder. Claude reads from it and writes the triage card back to it. With those files in place, "our standard" in the triage prompt means your own positions on term, law and carve-outs rather than a generic checklist.